The `## Sourcing events` block on the Open work page is where the supplier-quote-request skill of the Claude for Manufacturing plugin keeps its state between runs, in step 10, tracking responses. It holds an event's whole history: who was asked, when the buyer said it was sent, who responded, who was chased, and the decision. The block is written without a gate. It skips the two-turn approval of the `onboarding` skill because it is the buyer's own working record and not plant configuration.